**Troubleshooting: listing memories fails or changes after adopting `agent-memory-2026-07-22`**

These entries apply to Claude Managed Agents memory stores and the list call `GET /v1/memory_stores/{memory_store_id}/memories`.

*Symptom: a 400 error after adding the new beta header.* Check whether the request also sends `managed-agents-2026-04-01`. On memory store endpoints, `agent-memory-2026-07-22` is a replacement for that header, and a request carrying both gets a 400 error. If your code sets `betas` explicitly, swap the old value out.

*Symptom: behavior changed after an SDK upgrade.* The Python (0.116.0), TypeScript (0.110.0), Go (1.56.0), Java (2.48.0), Ruby (1.55.0), PHP (0.36.0), C# (12.35.0) and CLI (1.16.0) SDKs send `agent-memory-2026-07-22` on every memory store call in place of `managed-agents-2026-04-01`.

*Symptom: a 400 error on a request that sets `depth`.* Under the new header, the valid choices are `0`, `1`, or leaving the parameter out. Any other value is rejected with a 400.

*Symptom: the sort order you asked for has no effect.* The server now defines a stable order of its own and ignores both `order_by` and `order`.

*Symptom: a prefix filter no longer works as it did.* The `path_prefix` value has to end with `/`, and it matches whole path segments where it used to match a substring.

*Symptom: a saved page cursor stops working.* Cursors issued without the header are invalid once the header is sent. Begin again from the first page.

*Symptom: you never adopted the header, yet the list behaves differently.* On July 22, 2026, `managed-agents-2026-04-01` took on the same list behavior, so the ordering, `depth` and `path_prefix` rules above apply to it as well.